**Q: "How We Claude Code" phase 2: what does the prompt use as input, and where does it look?**

It uses the spec file from phase 1. The phase 2 `PROMPT.MD` in Anthropic's `cwc-workshops` repository opens with this instruction to the AI:

```
Read ../phase-1-planning for its spec file, then help me figure out the overall design of this app.
```

The order is explicit: read the spec first, then help the user work out the app's overall design. Watch the folder name, because the two files disagree. The prompt points to `../phase-1-planning`, while the workshop README calls the phase 1 folder `phase-1-exploration`. According to the README, phase 1 is an interview-driven brainstorm that produces a product spec for a no-account, link-based bill-splitting app.